**Q: Our bill for Claude Sonnet 5.5 crept up on jobs where we use the top two effort levels. The logs show activity after the task looks complete. Is that a bug?**

It is known behavior. With the effort parameter (the setting that governs how much thinking, tool calling, and self-verification the model does) at `xhigh` or `max`, Claude Sonnet 5.5 can launch review rounds of its own once it has finished the task. Those rounds consume extra tokens and extra time. Anthropic's fix is a prompt: open the Prompting Claude Sonnet 5.5 guide, copy the text under "Thoroughness at `xhigh` and `max` effort," and add it to your system prompt. It keeps the additional work pointed at the task you assigned.